A developer may find that Claude Code already knows the address and credential of the organization's LLM gateway (the proxy sitting in front of the model provider) as soon as it starts. That happens when an administrator has distributed the values ahead of time. Administrators can do so with managed settings, with device management, or with an `apiKeyHelper`, so it is worth checking for an existing configuration before setting anything by hand.